**`status` and `is_error` never share a block**

`status` and `is_error` exclude each other on a `tool_result` block in the Claude Messages API, whatever their values. Pairing `status` with `is_error: false` breaks the rule as well. An error reported through `status` looks like this:

```json
{ "type": "tool_result", "tool_use_id": "toolu_01", "status": "failed", "content": "The build stopped: missing dependency." }
```

As with `is_error: true`, the `content` of a `failed` result has to be text and can't be empty.